# Planner and Reviewer Compared in the Road Trip Planner Quickstart

The road trip planner in `anthropics/claude-quickstarts` runs two Claude Managed Agents in one session. The planner is a `multiagent` coordinator, and the Plan reviewer is the single entry in its roster, spawned as a session thread.

| | Planner | Plan reviewer |
|---|---|---|
| Stored model | `claude-sonnet-5` | `claude-opus-5` |
| Model picker | Overrides its model | No effect; the thread always runs the stored model |
| Thread | The session's primary thread | A subagent thread |
| How its text arrives | `agent.message` previews, token by token | Buffered events, so the critique lands whole |
| Roster | Has one | Cannot have one |

The roster row reflects a platform limit. A Managed Agents roster is flat, holding 1 to 20 entries at a depth limit of 1.

Streaming previews explain the text row. They cover only `agent.message` text deltas and the start of `agent.thinking`, on the primary thread. Tool calls, like subagent threads, arrive buffered.

While the reviewer works, the UI relies on status signals. `agent.thread_message_sent` switches the activity line to "waiting on Plan reviewer..." until the reply comes back. At other moments, thinking starts set the activity line, `span.model_request_*` events supply the working state and token stats, and `session.error` separates a retry under way from a dead turn.

Picking another planner model starts a new trip, because the model attaches at `sessions.create`, as vaults do. A credential inside a vault that a running session already holds can be updated, but a different model or vault means a new session.